**Do I have to install the `azure-workload-identity` webhook on AKS myself before pods can authenticate to Claude?**

Not on Azure Kubernetes Service (AKS). Enabling workload identity installs the `azure-workload-identity` mutating webhook for you, and manual deployment is only for non-AKS clusters. The webhook is the component that injects the Azure identity variables into pods using Entra Workload Identity, the AKS path for Workload Identity Federation with the Claude API.

Enable both features, then save the cluster's OpenID Connect (OIDC) issuer URL, which you need later for the federated credential on your managed identity:

```bash
az aks update \
  --resource-group <RESOURCE_GROUP> \
  --name <CLUSTER_NAME> \
  --enable-oidc-issuer \
  --enable-workload-identity

AKS_OIDC_ISSUER=$(az aks show \
  --resource-group <RESOURCE_GROUP> \
  --name <CLUSTER_NAME> \
  --query oidcIssuerProfile.issuerUrl -o tsv)
```